**Pre-launch cost checklist for a Claude Managed Agents team (beta, Python SDK)**

Run through these items before shipping a coordinator, an agent that delegates to other agents, whose `multiagent` block uses `multiagent_20261001`. Amazon Bedrock supports only the `coordinator` type, so the settings below concern other platforms.

- [ ] **Inline agents have been considered.** `subagents.inline_agents` is on unless changed. While on, it lets the coordinator define its own helpers, and those run on the coordinator's model with the coordinator's full tool set.
- [ ] **Cheap workers are actually enforced.** If the roster (`subagents.predefined_agents`) exists to route work to cheaper models or narrower tool sets, set `subagents.inline_agents` to `{"type": "disabled"}`, which confines delegation to the listed agents.
- [ ] **Workflows follow the same rule.** With dynamic workflows on, also set `workflows.inline_agents` to `{"type": "disabled"}` and name those workers in `workflows.predefined_agents`.
- [ ] **The workflow setting is deliberate.** Omitting `workflows` leaves the feature on. The usual choice is `{"type": "enabled"}` together with a `system` prompt line stating which tasks start a run. Where cost has to be kept down or workflows are not wanted, send `{"type": "disabled"}`.
- [ ] **Fan-out is understood.** The roster holds up to 20 unique agents, and each can be spawned multiple times, so a short roster does not mean few threads. The `system` prompt can say how many to use at once.
- [ ] **The session has a budget whenever workflows are on.**

```python
session = client.beta.sessions.create(
    agent=orchestrator.id,
    environment_id=env.id,
    async_tools={"type": "enabled"},
    budget={"type": "limit",
            "max_list_cost": {"amount": "2500", "currency": "USD"}},
)
```

Here `orchestrator` is the coordinator and `env` the environment. Read the amount as cents: `"2500"` is $25, and `"500"` is $5.